**Q: What's the name of the Claude feature where it reasons again after one tool call and before the next? And how was it switched on?**

That's interleaved thinking. Anthropic launched it in beta on May 22, 2025, as a feature that enabled Claude to think in between tool calls. At launch you turned it on by sending this beta header value with your Claude API request:

```
interleaved-thinking-2025-05-14
```

The date inside the header, 2025-05-14, is part of the identifier and differs from the May 22 launch date, so copy the string exactly rather than building it from the release date.